A practice manager is writing a cheat sheet for advisors who dislike memorizing commands. She needs to know what they can type when someone new shows interest in the firm, including when no paperwork has arrived yet.

The prospect-intake skill in Anthropic's Claude for Financial Advisors plugin lists two kinds of trigger phrases. The direct ones are "prospect intake", "/prospect-intake", "new prospect intake", "clean up [prospect]'s statements", "process [prospect]'s files" and "what to expect note for [prospect]". The skill also triggers on the way an advisor raises a prospect before any file exists: "I met with a potential client/customer", "[name] is interested in becoming a client", "I have a new prospect" and "how should I proceed with [name]". The second group works because the skill treats a request without documents as a normal starting point and begins by finding the files.